An auto parts wholesaler still receives some orders the old way, as documents sent over the phone line. The purchasing assistant wants to see what has arrived lately, who sent each item and when.

The RingCentral plugin for Claude includes a skill for this called `fax-inbox`. It works in two steps. First, it presents the fax inbox of the authenticated RingEX Phone user, the person who is signed in, as a clickable list of recent faxes. Then, once she selects a fax from the list, it reads back that fax's sender and time. It also reads back the cover-page text, but only when that text is available, so some faxes may come back without it. The skill excludes SMS, which keeps text messages out of this list.